**Worked example: following one Cowork prompt through its events**

An organization on a Team plan exports Cowork events to an OpenTelemetry collector (monitoring is available on Team and Enterprise plans). A user on Claude Desktop 18.19841.0 connects a project folder and asks Cowork to run a script. An admin filters on `prompt.id`, the attribute that links all events from one prompt.

The standard attributes set the scene. `workspace.host_paths`, a string array of connected folder paths, holds the project folder. `terminal.type` reads `non-interactive`, the value for Cowork.

Submitting the request produced a `user_prompt` event with `event.timestamp` (ISO 8601), `event.sequence` and `prompt_length`. The text itself belongs in `prompt`, and content capture settings decide whether it is included.

When `Bash` finished, Cowork logged `tool_result`. The admin reads `tool_name`, `tool_use_id`, `success` (`"true"` or `"false"`, as a string), `duration_ms` and `tool_result_size_bytes`, along with `event.timestamp` and `event.sequence`. A failed call would add `error`, and an MCP tool would add `mcp_server_scope`. Depending on content capture, `tool_parameters` and `tool_input` describe the call's parameters and arguments. To learn how this call was approved, the admin copies its `tool_use_id` and looks up the tool decision event with that value.

Midway through, Claude showed a code snippet by calling a message tool, a tool that writes to the user. This organization captures model response text, so the message has its own `assistant_response` event. The snippet is in `response`, and `tool_use_id` matches the `tool_result` event for that call. Without response capture, the message would have no model response event. The separate event requires Claude Desktop 18.19841.0 or later.